Enterprise adoption is the subject of one of the four Anthropic resources behind the Claude Code prompt library, the page of prompts to copy into Claude Code. That resource is a PDF on resources.anthropic.com with the title "Scaling agentic coding across your organization", known for short as the Scaling agentic coding guide. Its address is https://resources.anthropic.com/hubfs/Scaling%20agentic%20coding%20across%20your%20organization.pdf.